**Q: Can Claude Cowork run my recon automatically when new exports land?**

Claude Cowork can run it as a scheduled task. Type `/schedule` in the prompt, or open Scheduled in the Cowork sidebar, and your customized skill runs against the newest exports automatically. For example:

```
/schedule Every Monday at 9am, if new subledger exports are in FY26-Close/Intercompany, run /journal-entry against them and write the recon workbook and JE draft to that folder.
```

This task runs every Monday at 9:00am. If new exports are in the folder, it runs `/journal-entry`, the Finance plugin's journal entry skill, sorts the breaks, and writes the workbook and draft to the close folder.